**Q: Do I need an orchestrator with Claude Code's self-hosted Agent Proxy? What does it buy me?**

The orchestrator is optional, and it's recommended. It holds your environment secret, the credential that registers runners, and it starts a runner for each session that's queued with no runner available. A runner is the pod, VM, or container that registers with Anthropic, takes a session, and checks out its repository.

The benefit for secret handling depends on placement: when each runner starts on a different host from the orchestrator, the environment secret stays off the runners. An on-demand runner has the single-use secret that its `spawn-runner` hook receives.